Priya is building a travel assistant in TypeScript, and her project already validates everything with Zod. She wants Claude to look up the weather without her describing the same input a second time in another format.

The Anthropic TypeScript SDK has a beta helper for this case, `betaZodTool`. It creates a runnable tool, meaning a tool definition bundled with the `run` function that does the work, and it takes a Zod schema as `inputSchema`. Priya imports it from `@anthropic-ai/sdk/helpers/beta/zod` and supplies four fields: `name`, `inputSchema`, `description` and `run`. In the code, `z` is Zod.

```ts
import { betaZodTool } from '@anthropic-ai/sdk/helpers/beta/zod';

const weatherTool = betaZodTool({
  name: 'get_weather',
  inputSchema: z.object({
    location: z.string().describe('The city and state, e.g. San Francisco, CA'),
    unit: z.enum(['celsius', 'fahrenheit']).default('fahrenheit'),
  }),
  description: 'Get the current weather in a given location',
  run: async (input) => {
    return `The weather in ${input.location} is ${input.unit === 'celsius' ? '22°C' : '72°F'}`;
  },
});
```